**Q: New here. What are the actual steps for getting promoted to a role like Member or Maintainer in the Model Context Protocol project?**

SEP-2148, the MCP Contributor Ladder created 2026-01-15, lays out four steps:

1. **Nomination:** You or your sponsor open an issue using the nomination template. It includes links to contributions that demonstrate the requirements, along with sponsor confirmations.
2. **Community review:** The community gets a 7-day period to give input.
3. **Decision:** The approving authority for that role reviews the nomination and decides.
4. **Onboarding:** The new role-holder receives the appropriate access and onboarding.

The approving authority depends on the role. Advancement to Maintainer, for example, needs Core Maintainer approval.